**Telling Claude's script apart from the calls it triggers**

One Claude API message can hold both a script that Claude wrote and the tool calls produced by running it. In the Claude Cookbook's Python example of Programmatic Tool Calling from November 2025, run on `claude-sonnet-4-6`, the visualizer marked the script's block, a Server Tool Use block with ID `srvtoolu_015GTpFmCbd2JPAQLAioB4Qb`, as "direct". It marked the three `get_custom_budget` Tool Use blocks, whose IDs used the `toolu_` prefix, as "code execution environment", because the script had issued them. The label that carries this origin for each call is the caller.